**Decision guide: filling an empty cell in an alts brief**

The alts-brief skill in Anthropic's Claude for Financial Advisors plugin builds a position table and a performance-metrics table for a household's alternative investments. Data comes from reads of connected platforms, which return statuses such as `OK` or `PARTIAL`. A cell without a figure takes one of two markers and never a guess. These questions decide which.

1. **Did a platform answer and either not hold the field or not state it when asked?** Write "not available". A line under the table names the field for that fund and gives the platform's reason.

2. **Has nothing answered yet?** Write "— pending [source]", where [source] names what would supply the figure: a platform not yet connected, a `PARTIAL` read, a call that returned an error, a fund document or the advisor.

3. **Did an error keep the field from the read?** An error says nothing about whether the platform holds the field, so the cell is "— pending [source]", in an `OK` read as much as a `PARTIAL` one, and the error is quoted under the table. The exception is a field a source already answered without: it stays "not available" even if a later follow-up errors or is refused. No field carries both markers.

4. **Did the figure come back empty or zero from a platform that doesn't carry it?** Write "not available", never `$0` or `0%`. A zero belongs in a cell only when the platform reports it as a real value for that field.

5. **Did a figure arrive under a different name,** such as an estimated position value where the column is NAV (net asset value), or a purchase amount where it is Commitment? The column stays "not available". The figure goes on the fund's line under the table with the platform's own name and date.